**`created_at` and `deprecated_at` in the Claude Models API**

`created_at` and `deprecated_at` are datetime fields on each model returned by the Claude Models API, both written as RFC 3339 strings. `created_at` gives the time at which the model was released, and it may be set to an epoch value if the release date is unknown. `deprecated_at` gives the time of the model's most recent deprecation. It is populated for models whose `lifecycle` stage is `deprecated` or `retired`, and it is `null` while the model is `active`.